A purchasing agent receives a Word contract from an outside vendor and needs one payment term changed. Anthropic's docx skill gives the steps for editing an existing file:

```bash
python3 -c "import sys,zipfile; zipfile.ZipFile(sys.argv[1]).extractall('unpacked')" doc.docx
python scripts/merge_runs.py unpacked/
# edit unpacked/word/document.xml in place
(cd unpacked && rm -f ../out.docx && zip -XrDy ../out.docx .)
```

Unpacking goes through Python's `zipfile` rather than `unzip`, since `unzip` restores symlinks and a docx from external parties is untrusted. `merge_runs.py` coalesces fragmented text so it can be found. The XML is edited in place and must not be reformatted or pretty-printed. If the vendor had sent a legacy `.doc` file, it would need converting first with `python scripts/office/soffice.py --headless --convert-to docx file.doc`.